# Design note: pairing "on" and "off" activities from the Compliance API feed

A monitor built on `GET /v1/compliance/activities` can track controls that get added and later removed. Three such pairs are described here, and each needs its own key.

**Organization allowlist for desktop extensions.** `desktop_extension_allowlisted` marks an extension joining an organization's allowlist, and `desktop_extension_removed_from_allowlist` marks it leaving. Both give the DXT extension ID in `extension_id`. Because the list belongs to one organization, the monitor keys this state on the organization together with the extension.

**Global blocklist for desktop extensions.** `desktop_extension_blocklisted` is the addition and `desktop_extension_unblocked` is the removal. These also carry the DXT extension ID in `extension_id`. The blocklist is global, so the extension ID alone is the key. The monitor stores the two lists separately: an unblock is a change to the global blocklist and must not be displayed as an allowlist addition.

**Inference hooks configuration.** Inference hooks sends an organization's prompts, responses and files, or their details, to an endpoint for a verdict. Here the pair is uneven. One type, `inference_hooks_config_updated`, covers both creating and updating the configuration, while `inference_hooks_config_deleted` covers removal. The type name therefore cannot distinguish a first setup from a later edit, and the monitor has to compare fields.

The field chosen for comparison is `fail_mode`, which governs requests when the Inference hooks endpoint cannot be reached. Under `fail_open` they are allowed, and under `fail_closed` they are blocked. A change between the two values is reported as its own event.

**Paging.** A page can hold fewer than `limit` activities while `has_more` is `true`, so the monitor continues until `has_more` is `false` before computing state.